Ninety days is the longest automatic lifetime you can give a file in the Claude Files API, and one hour is the shortest. The duration is expressed as a whole number of seconds, from 3,600 at the low end to 7,776,000 at the high end; one week, for instance, is 604,800. Decide on the value before sending the file, since expiration is fixed at upload and cannot be changed afterward. The number goes in the upload form field named `expires_in_seconds`.